**Q: On Claude Enterprise with a BAA in place, can staff use voice, web search and Research, or is it plain text chat only? And what about having Claude make files?**

It goes beyond text chat. Chat, Voice, Web search and Research are all eligible under Anthropic's Business Associate Agreement (BAA) in Claude Enterprise. File creation & code execution is eligible too, with one exclusion: network access and external sites are not included. This coverage isn't automatic on a standard Enterprise plan. The organization's Primary Owner has to activate HIPAA compliance in the HIPAA-ready Claude Enterprise organization settings under "Data and privacy" and accept the BAA before these core chat features are covered.